`GET /checkpoint`, `GET /keys`, `GET /tile/{level}/{index}` and `GET /tile/entries/{index}` hand out the raw material of the Access Transparency transparency log (beta). In that order, they return the latest signed checkpoint, the verifier key set, a Merkle hash tile and an entry bundle of leaf bytes, where a leaf is one serialized event. They are four of the six read-only Compliance API endpoints under `/v1/compliance/transparency_log/`. Checkpoints, tiles and entry bundles match the C2SP tlog-tiles wire format exactly, an open specification for serving this kind of log.